**Is Claude's thinking feature still preview-only outside Anthropic's own API?**

*We call Claude directly today and may also go through a cloud provider. I remember new features being beta or missing there. What's the status of thinking?*

Thinking is stable on all of these platforms:

- Claude API
- Amazon Bedrock, including bedrock-runtime
- Claude Platform on AWS
- Claude Models on Google Cloud, both Anthropic managed and Google managed
- Microsoft Foundry

It is also eligible for zero data retention (ZDR), with restrictions that apply to Covered Models.

The stable status doesn't extend to every related option. Thinking titles, which show what Claude is working on, and the streamed estimated token count, which shows progress while Claude thinks, are both in beta.